# Eight minutes in the life of a prompt cache entry

This timeline follows a 10,000-token system prompt in the Messages API's 5-minute prompt cache, as Anthropic measured it on October 20, 2026, on Claude Fable 5.1, Claude Opus 5.5, Claude Sonnet 5.5, and Claude Haiku 5.5, three times per model.

- **Minute 0:** A request writes the prefix to the cache.
- **Minute 4:** A request with `max_tokens: 0` returns no output, reads the whole entry, and writes nothing.
- **Minute 8:** The next request still reads the whole entry. Without the minute-4 request, it read nothing and wrote the prefix again in all 12 trials.

The minute-4 call acts as a keep-alive request: one sent during a pause to refresh the 5-minute cache, as an alternative to the 1-hour duration. List prices per million tokens show what a read and a rewrite cost:

| USD | Claude Opus 5.5 | Claude Sonnet 5.5 |
| --- | --- | --- |
| Input | $4 | $2 |
| 5-minute write | $5 | $2.50 |
| 1-hour write | $8 | $4 |
| Cache read | $0.20 | $0.10 |
| Output | $20 | $10 |

For 10,000 tokens on Claude Opus 5.5, a read is $0.002 and a 5-minute rewrite is $0.05. Claude Sonnet 5.5 halves both. Read prices differ by model.

A working refresh is not always the cheaper choice. Anthropic's cost runs sent keep-alives with `max_tokens: 1`. On August 23, 2026, Claude Sonnet 5 saved 7.7% against the 1-hour cache with 5% of turns paused and about nothing at 10%, and Claude Opus 5 showed no measurable difference. Both cost more with pauses of 6 minutes or more before every turn, so both should use the 1-hour duration. Claude Opus 5.5 saved money at 5% and 10% paused but lost it when every turn had such a pause.